Seven columns make up the flattened CSV in an illustration of preparing ELISA results for upload to a laboratory information management system (LIMS). Four of them are `sample_identifier`, `well_position`, `measurement_value` and `measurement_unit`; the other three are `instrument_serial_number`, `analysis_datetime` and `assay_type`. The final step shown is validation against common LIMS import requirements. This scenario is an illustrative usage example, titled "LIMS-ready flattened output", in instrument-data-to-allotrope, a skill in the bio-research plugin of Anthropic's knowledge-work-plugins repository.